New hires at a parking-payments company ask the team lead the same three things about Claude: what it costs, what the model names in the code mean, and when a model goes away. Tired of digging through browser history, he wants one location he can remember.

On platform.claude.com, the three pages that answer those questions share the path `/docs/en/about-claude/`:

- Pricing covers cost, with the full price list including batch discounts and prompt caching rates: https://platform.claude.com/docs/en/about-claude/pricing
- "Model IDs and versioning" covers how model IDs, aliases and pinned snapshots work: https://platform.claude.com/docs/en/about-claude/models/model-ids-and-versions
- "Model deprecations" covers lifecycle status and retirement commitments for every Claude model: https://platform.claude.com/docs/en/about-claude/model-deprecations

The second address has an extra `models/` segment after the shared path, which the other two lack. He pins all three links in the team channel.